Three products share one Claude Console organization at an events company: a seating planner, a badge designer and a venue-scouting agent. The scouting agent runs on a self-hosted Claude Managed Agents server, and its developer wants linked pictures and PDFs refused altogether, having learned that the server's web and MCP settings don't cover them.

The switch for this is in the Claude Console. An organization admin can turn off images and PDFs by URL there, and must do so in the organization that the server's Developer API key belongs to. Its reach is wide: the setting applies to every application in that organization. Before asking the admin, the developer should find out whether the seating planner or the badge designer sends images or PDFs by URL, because they would be affected too.